**Q: What happens in the clinical-trial-protocol-skill if one of the steps errors out?**

The clinical-trial-protocol-skill, in Anthropic's GitHub repository anthropics/life-sciences, leaves the decision to the user. The skill is an orchestrator, a top-level workflow that runs numbered steps, and each step's instructions live in a separate subskill file. When a step fails or returns an error, the skill tells Claude to display the error message from that subskill and then ask "Retry step? (Yes/No)". Answering Yes re-runs the step that failed. Answering No saves the current state and exits the orchestrator. The saved state is what allows the user to restart the skill later and resume the protocol work.